One model has async tools on Amazon Bedrock (bedrock-runtime) and Claude Platform on AWS, is absent from the lists for Amazon Bedrock and Microsoft Foundry (hosted on Azure), and belongs to the Opus family. It also accepts `status: "running"` tool results through the Messages API on the Claude API, Microsoft Foundry (hosted on Anthropic), and both Claude Models on Google Cloud offerings, Anthropic managed and Google managed. On bedrock-runtime, it needs InvokeModel instead of Converse, and AWS GovCloud is excluded. That model is Claude Opus 5.6.